**New here. What do I need to ask our claude.ai admin for first when we decommission a Claude Enterprise MCP tunnel, and can any admin do it?**

The person needs to be an Owner, meaning the Owner or Primary Owner role. That role handles the parts of the removal that happen in claude.ai, while you run the commands on each install of the tunnel stack.

Your first request is the connectors. Ask the Owner to open **Organization settings > Connectors** (https://claude.ai/admin-settings/connectors) and remove each custom connector pointing at the tunnel domain. Every such connector has to go, so include the domain in your message. Wait for confirmation that this is finished, and only then stop the stack on your cluster or host.